Shutting down the Zoom Video SDK on Windows follows a fixed order in the session join example of the partner-built Zoom plugin. A program still in a session first calls `leaveSession(false)`; otherwise that step is skipped. Three statements follow, acting on the SDK pointer `g_sdk`:

```cpp
g_sdk->cleanup();
DestroyZoomVideoSDKObj();
g_sdk = nullptr;
```

The example runs this sequence after a failed join attempt and again at normal exit once the message loop ends, both times through a helper function called `Cleanup()`.